An agent that reads a spreadsheet and produces a summary needs file traffic in both directions. With Claude Managed Agents (beta), the spreadsheet is uploaded and then mounted by listing it in the session's `resources`. The summary travels back after the agent saves it under `/mnt/session/outputs/`: your code lists the files scoped to the session with `scope_id=session.id`, skips entries that are not `downloadable`, and fetches the rest by ID. All three Python methods involved, `upload`, `list` and `download`, belong to the `client.beta.files` namespace.